A developer building a podcast discovery app is about to create the database table that stores a vector for each episode transcript. He must fix the vector length now and decide how much transcript to send at once, and he is unsure whether changing models later would force different limits.

Anthropic does not make an embedding model, and its embeddings guide covers Voyage AI by MongoDB. Four of Voyage AI's latest text embedding models share the same specifications: `voyage-4-large`, `voyage-4`, `voyage-4-lite`, and `voyage-code-4`. Each has a context length of 32,000 tokens. Each supports an embedding dimension, the count of numbers in a vector, of 1024 by default, with 256, 512, and 2048 as the alternatives.

With default settings, he sizes the column for 1024 numbers and keeps each transcript piece within 32,000 tokens. Those sizes hold for any of the four models.